A curriculum designer's script turns existing diagrams into new Zoom whiteboards. Starting the job works, but she also wants the script to check whether the job has finished, and she wonders if that check needs a permission of its own.

The granular OAuth scopes reference in the partner-built Zoom plugin, part of Anthropic's knowledge-work-plugins repository, gives separate scopes for the two calls. A scope is the permission string tied to a Zoom API endpoint. "Create a new whiteboard by import" is listed with `whiteboard:write:import` or `whiteboard:write:import:admin`. "Get whiteboard import status" is listed with `whiteboard:read:import` or `whiteboard:read:import:admin`. Only read scopes appear on the status endpoint, so her script pairs a write scope for starting the import with a read scope for following its progress.